**Q: A colleague told me the legal-clinic plugin's setup only gives document examples for immigration and housing clinics. We do family and consumer work. Is she right?**

She is mistaken. The table of common documents in the `cold-start-interview` skill, the professor's setup interview for the legal-clinic plugin in anthropics/claude-for-legal, has rows for family and consumer practice too. Under family it lists the protective order petition, custody motion and financial disclosure. Under consumer it lists the debt validation letter, FDCPA demand and answer to a collection suit. The table belongs to Part 5 of the interview, which asks the professor for the 3-5 documents students draft most often in each practice area so that `/draft`, the drafting command, has templates to start from.